**Comparing the Three "Agent Assist" Skills in DataRobot Agent Skills**

Three skills in the Claude marketplace listing for the DataRobot Agent Skills plugin share the name stem `datarobot-agent-assist`. They appear alongside `datarobot-agent-llm-selection`, `datarobot-app-framework-cicd`, and `datarobot-data-preparation`. Each of the three has a description that states what the user wants to do and gives trigger terms, meaning words whose mention by the user indicates that the skill applies.

| Skill | What the user wants | Trigger terms include |
|---|---|---|
| `datarobot-agent-assist` | To design, build, code, simulate, or deploy an AI agent (not a predictive model) to DataRobot | agent_spec.md, dr-assist, datarobot-agent-assist, dress rehearsal, swarm |
| `datarobot-agent-assist-build` | To design, build, code, or deploy an AI agent on DataRobot | agent_spec.md, dress rehearsal, the DataRobot agent template, LangGraph, CrewAI, LlamaIndex, NAT |
| `datarobot-agent-assist-simulate` | To adversarially test, evaluate, or harden an implemented AI agent before deployment | swarm simulation, attack testing, persistence testing, evaluation criteria |

The first two overlap heavily. Designing, building, coding, and deploying appear in the stated purpose of both, and both list agent_spec.md and dress rehearsal as triggers. They differ in that `datarobot-agent-assist` adds simulating to its list of activities and explicitly sets predictive models aside, while `datarobot-agent-assist-build` names the DataRobot agent template together with LangGraph, CrewAI, LlamaIndex, and NAT.

Timing sets the third apart. The description of `datarobot-agent-assist-simulate` carries two conditions: the agent has already been implemented, and deployment has not yet happened.